Treating the first text block as the answer would have gone wrong in Anthropic's example of Claude Opus 5.6 streaming a web search through the Claude Messages API. That block only announced the plan to check New York City's weather. The search call and its results came next, and the real answer started in the fourth block. More blocks followed, with the last one numbered 17. The number that separates them is the `index` field on content block events: 0 for the preamble, 1 for the call, 2 for the results and 3 for the start of the answer.